A finance firm that wants to know what Anthropic's financial analysis solution costs, or how it is implemented, can look in either of two places: the AWS Marketplace or Anthropic's Sales team. For questions about the product, Sales is the contact. These channels apply to Claude for Financial Services, which connects Claude to financial data providers.